A hotel revenue manager has been frustrated by suggestions that turn out to exceed what the property allows. He wants to hear the limits before he hears a number, and he wants to know whether a lasting rate change and a weekend deal share the same limit.

The pricing-promotions skill of the merchant agent in Anthropic's anthropics/commerce-agents repository names two separate caps. `max_price_delta_pct` bounds a permanent price move. `max_promotion_discount_pct` bounds a promotion's depth, meaning how large its discount can be. Both come back from the `get_pricing_context` tool, and the skill tells Claude to state the caps before giving a figure. The manager's lasting rate change is therefore measured against the first cap and his weekend deal against the second, and he reads the limits ahead of the proposed number.